*As far as I know, computer use is the only way to have Claude Sonnet 5 act on a website. My whole task lives in a web app. Am I missing an option?*

You are. Alongside computer use, Claude Sonnet 5 supports the browser use tool, which is intended for tasks inside webpages. Its identifier is `browser_toolset_20260801`. Since everything you need happens within a web app, it matches your case. Take care not to mix it up with the similarly dated `computer_toolset_20260801`: that one is the computer use toolset, which Claude Sonnet 5 supports along with the `computer_20251124` tool version. The two toolsets share the `20260801` suffix, and the `browser_` or `computer_` prefix tells you which tool you have.